**Create workspace** is the Claude Console action through which workspace geo gets set. Workspace geo determines where Claude Platform stores the workspace's data at rest and runs endpoint processing.

1. Open Workspaces at `platform.claude.com/settings/workspaces`.
2. Click **Create workspace**, which opens `platform.claude.com/settings/workspaces/new`.
3. Type a name, check the value shown in the **Workspace geo** field, and click **Create workspace**.

The value can't be changed later, and `"us"` is currently the only one available. Workspace geo isn't configurable on Claude Platform on AWS or on Claude Models on Google Cloud (Anthropic managed).